`Notice:` and `Error:` are the two prefixes that show how Claude Code handled a worktree problem when a session is resumed in a non-interactive `claude -p` run or through the Agent SDK. A git worktree is the separate checkout that isolates a session's file edits. A `Notice:` message on stderr means the session continues, but without isolation. An `Error:` message means Claude Code refuses the resume and stops.